**Fixing a bad MCP tunnel domain for Claude Enterprise. We deploy with Kustomize and our install isn't called `mcp-tunnel`. Which commands apply?**

Use the Helm instructions wherever your tool has none of its own. That rule covers Argo CD and `kubectl apply`, and Kustomize counts under `kubectl apply`.

The Helm commands for correcting a domain or ID assume a values file called `values.yaml` and the name `mcp-tunnel`. Since your install has another name, put that name in place of `mcp-tunnel` in every step and command, including those in related procedures you're sent to along the way.

For anyone on Docker Compose, the matching convention is that commands run in the install's deployment directory. All of these defaults hold unless a particular step says otherwise.